**Mythos 5 and Fable 5 are offered separately, so I assume that means two system cards. Links to both, please?**

There is one link, because there is one card. Anthropic published a single system card for Claude Fable 5 and Claude Mythos 5 together:

https://www.anthropic.com/claude-fable-5-mythos-5-system-card

A system card is the document that reports a model's safety evaluations and deployment decisions. You are correct that the two models are offered separately: Claude Mythos 5 is meant for defensive cybersecurity workflows, and only organizations verified through Anthropic's verification programs, such as the Cyber Verification Program, can use it. It has the same specifications and pricing as Claude Fable 5, though, and the two models also share this one card.